**If I put our billing system's API key into a Claude Tag bundle, does Claude get to read the key? And who ends up able to use it?**

Claude doesn't see it. A credential in a Claude Tag bundle lets Claude call a service without seeing the secret, because Agent Proxy adds the secret to Claude's requests to the hosts that you list. In the Claude Tag API (beta, Claude Enterprise plan), that list is the credential's `allowed_hosts`.

Hidden doesn't mean restricted to a few people, though. Anyone who can work with Claude where the bundle applies can have Claude use the credential. For that reason, give the secret only the access that Claude needs, for example a billing key limited to the lookups the team performs.